A freelance developer, Tomás, is building an Android app through which a bicycle shop's mechanics can look at a customer's bike over video. A customer taps "Start call", and Tomás is unsure what his code should do first.

The Android Lifecycle Workflow page in the Zoom plugin for Claude puts the token first. Step one of its operational sequence for the Zoom Video SDK reads: "Request token from backend using app auth context." The app asks its own backend server for the token, using the authentication context the app already has. This comes before the SDK is initialized and before any session is joined.

The order fits what follows, because the token is one of the inputs for joining, together with the session name/topic and a display name. Tomás therefore wires the button to the backend request, and initializes the SDK once the token has arrived.